It is January, and the manager of a US catering business needs a list of the independent workers paid last year, with totals and whether tax details were collected for each. The books are in Xero. In year-end mode, the tax-season-organizer skill in Anthropic's small-business plugin tells Claude to read `get_1099_report_summary` first. For a US organisation, Xero already computes the 1099 view in one call: payees, totals for the year and each contact's tax-ID status. Claude uses it as the candidate list and skips to the W-9 check. The skill's guide gives this example, for shape only:

```
Xero 1099 summary, tax year 2025:
  Rivera Design Co        USD 14,200   tax ID on file
  M. Okafor               USD  2,850   no tax ID — collect W-9
  Northgate Electrical    USD    580   under threshold — near-threshold list
```